**A stale copy can erase a colleague's repository grant**

Your tool saved a Claude Tag Bundle's write access list as `["acme/api"]`. Later, a colleague added `acme/web` in claude.ai. Resending the saved list removes `acme/web`, because a sent list fully replaces the stored one. Reordering, changing letter case, or repeating entries makes no difference, and the read-only list is untouched if you omit it. Fetch the current list and merge before writing:

```json
{"repositories": ["acme/api", "acme/web"]}
```

These are the semantics of Update Bundle Repositories, part of the beta Claude Tag API for Claude Enterprise organizations.